**Who gets to write to my approvals table?**

*Chatty one, sorry! I keep a table of cleared deploys for my Claude Platform agent, which uses async tools. My plan: when Claude tells me the tests passed, I add a row. Good enough?*

The table is the right idea, but that way of filling it undoes the protection. Your application should refuse the risky call until its own records show that the approval or check passed, and those records must come from the approver or the checking system itself.

In your case, the test system supplies the row. Nothing Claude sends should create it, and neither should text that a tool passes on, such as a log line or email claiming success. With no row present, your deploy function refuses the call.